**Repeating a Slack channel setup request**

If a workflow sends the setup request for a Slack channel twice, nothing is duplicated. The second call applies whatever settings it carries and gives back the channel that already exists, so a retry is harmless. This is how `POST /v1/organizations/claude_tag/slack_channels` behaves in the Claude Tag API, a beta on the Claude Enterprise plan. To read or update the channel afterward, use the identifier from that response: the `id` field, whose value begins with `slch_`.